**Does per-customer attribution work for every Claude deployment on Microsoft Foundry?**

No. On Microsoft Foundry, attribution with user profiles applies only to deployments hosted on Anthropic, so check how your deployment is hosted before building on it.

A user profile represents one end customer. Tagging requests with its ID lets a safety enforcement action apply to that customer instead of your whole organization. For a deployment hosted on Anthropic, the setup has two parts. First, create the profiles in a Claude API organization, because Foundry has no `/v1/user_profiles` endpoints. Second, link the organization that holds your Foundry resource to that Claude API organization before you send any ID.